# How to Create the Claude LTI Developer Key in Canvas

The Claude LTI is the LTI 1.3 integration between Claude for Education and Canvas LMS. Its first building block is a developer key in Canvas, and you need to be signed in to Canvas as an administrator to make one.

1. Open **Admin -> Developer Keys**.
2. Click "+ Developer Key" and pick "+ LTI Key."
3. Fill in the form with these values:

| Field | Value |
|---|---|
| Key Name | Claude LTI |
| Description | A short description of the LTI 1.3 app |
| Redirect URIs | https://claude.ai/lti/launch |
| Title | Claude LTI |
| Target Link URI | https://claude.ai/lti/launch |
| OpenID Connect Initiation Url | https://claude.ai/api/lti/login |
| JWK method | https://claude.ai/api/lti/keys |

4. Set the options under Additional Settings and Placements: Privacy Level goes to Public, and the recommended placements are "Course Navigation" and "Assignment Edit" in place of the defaults.
5. Click "Save." Canvas generates a Client ID for the key at this point.
6. Switch the key's state to **On**.

Two pairs of fields repeat a value. Key Name and Title both read "Claude LTI," and Redirect URIs and Target Link URI both point to the launch address. The login and keys addresses are different from the launch address and from each other, and both include `/api/` in their path.

Keep track of the Client ID, because installing the app in Canvas and enabling the connector in Claude for Education both ask for it.